While reviewing a junior colleague's pull request for a Claude Code plugin, Hannah finds four proposed labels for autonomous helpers: `helper`, `-agent-`, `my_agent` and `ag`. She suspects that they are poor choices and wants a reason for each.

All four appear as bad examples for an agent's `name` field in the agent-development skill, part of Anthropic's plugin-dev toolkit in the repository anthropics/claude-plugins-official. The skill rejects `helper` as too generic. It rejects `-agent-` because it starts and ends with a hyphen, `my_agent` because underscores are not allowed, and `ag` because it is shorter than 3 characters.

For replacements, Hannah can point to the skill's good examples: `code-reviewer`, `test-generator`, `api-docs-writer` and `security-analyzer`. Each uses lowercase words joined by hyphens, fits the 3-50 character limit, and starts and ends with an alphanumeric character.